# Worked example: one MCP tool description in two Claude Code environments

A Model Context Protocol (MCP) server has a tool whose description is 6,000 characters long, with an important usage rule near character 5,000. Two developers connect the server to Claude Code v2.1.296 or later, with default limits.

**Developer A has tool search working.** Tool search defers tool definitions until Claude needs them. Her session starts with only tool names and server instructions loaded, so the extra server has minimal effect on her context window. When Claude loads this tool through tool search, the limit on its description is 16,384 characters. All 6,000 characters fit, and the rule reaches Claude.

**Developer B uses a Microsoft Foundry deployment hosted on Azure.** Such deployments reject tool search on the server side. Claude Code notices and loads MCP tools upfront for that deployment. He tries `ENABLE_TOOL_SEARCH`, which can't help, since the deployment itself is refusing. A tool that isn't deferred keeps the shorter limit of 4,096 characters, so the description is cut there. Claude sees only what precedes the cut, and the rule at character 5,000 is lost.

Developer A would hit the same cut if her tool stopped being deferred, for example with tool search off, with the tool marked to load upfront, or with its server exempt from deferral.

**Fix for the server's author.** Shorten the description and move the rule to the opening lines. The server's instructions deserve the same treatment, because their default limit is also 4,096 characters.